**Q: I'm new to the Compliance API. How can I tell when our organization went from letting people open any folder in Claude Desktop to only approved ones?**

Look in the `updates` array of `ClaudeOrganizationSettingsUpdated` activities from `GET /v1/compliance/activities` for the type `claude_desktop_workspace_folders_limited` (`ClaudeDesktopWorkspaceFoldersLimited`). It records the Claude Desktop choice that sits under the "Allow workspace folders" setting. True means "Allow only the folders on the list" is chosen, and false or null means "Allow all folders" is chosen. The switch you describe has a `current_value` of true and a `previous_value` of false or null.

One condition affects how you read it: neither choice applies while "Allow workspace folders" itself is off, so false here does not prove that members could open folders.